**Q: My `PermissionDenied` hook always returns `retry: true`, yet for some denials Claude Code acts as though it returned nothing. Why?**

Those are probably denials where the auto mode classifier never reached a verdict. That happens in two situations: the classifier's response didn't parse, or a safety check separate from auto mode refused the classifier's own request. Your hook still runs in both, but Claude Code ignores `retry: true` in `hookSpecificOutput`. The model isn't left without guidance, because the rejection message for these denials already tells it whether to retry later or move on.

To confirm, log the hook's `reason` input field. For a no-verdict denial it starts with `Auto mode could not evaluate this action and is blocking it for safety`.